Daniel manages a customer support team and has been asked to add Claude Tag to the adoption report he prepares. He wants to know which data type carries those numbers and whom they describe.

In the Claude platform's organization Analytics API, the object is `AnalyticsClaudeTagMetrics`. It gives Claude Tag activity metrics for a single linked user on a given day. The wording differs slightly from neighboring objects: `AnalyticsChatMetrics` for Claude.ai and `AnalyticsCoworkMetrics` for Cowork are each described as covering a single user, whereas the Claude Tag object is described as covering a single linked user. Daniel's report should carry that qualifier, labeling each `AnalyticsClaudeTagMetrics` entry as one linked user's Claude Tag activity for one date.